Halfway through a weekend of transcribing family letters, a genealogist's Ruby script starts failing. Every call to the Claude API returns a 401, although nothing in the code changed since she signed in with `ant auth login`. She is about to create an API key instead.

Switching to a key is unnecessary. Through at least version 2.22.0, the `anthropic` Ruby gem reads an `ant auth login` sign-in but never renews it. Once the `expires` time shown by `ant auth status` has passed, calls fail with a 401 even though the sign-in is still good.

She can confirm the cause and then renew with the `ant` command-line tool:

```bash
ant auth status
ant models list
```

Running `ant models list` renews the sign-in. If that command fails, she signs in again with `ant auth login`.